During a busy stretch of rulemaking, a bank's regulatory counsel finds that a once-a-week summary arrives too late. He asks the platform team to run it more often, and they go looking for a timer inside the agent's files.

They will not find one there. Reg Monitor, the Managed Agent cookbook in Anthropic's claude-for-legal repository, does not schedule itself. The cadence lives in the deploying team's own workflow engine, so that is where the change is made.

Weekly is the default, and the weekly sweep uses the first example in `steering-examples.json`. The README notes that active regulatory environments may warrant daily runs, giving financial services rulemaking cycles and cross-border AI regulation as examples. The counsel's situation matches the first, so the platform team can switch their engine's trigger from weekly to daily.